**Q: I build MCP servers in Python. When MCP picked JSON Schema 2020-12 as its default, did the Python SDK have to change how it produces tool schemas?**

According to SEP-1613, it did not. SEP-1613 is the Model Context Protocol (MCP) proposal, created 2025-10-06 and now Final, that made JSON Schema 2020-12 the dialect assumed for embedded schemas, such as a tool's `inputSchema`, when no `$schema` field is present. It listed the MCP Python SDK as already compatible. The SDK uses Pydantic for schema generation, and Pydantic defaults to 2020-12 via `.model_json_schema()`.

That was the state recorded in the proposal. A Final SEP is kept as a historical record of the accepted design, so the current MCP specification and its changelog are the authority on requirements today.